**Non-compete enforceability in `/hiring-review`: does Claude answer from what it already knows?**

It is instructed not to. The `/hiring-review` skill in Anthropic's claude-for-legal repository (employment-legal plugin) tells Claude not to state restrictive-covenant or exemption rules from memory. Restrictive covenants are terms such as non-competes, and exemption rules govern whether a role is classified as exempt or non-exempt. Every jurisdiction-specific call is to rest on sources that were researched, cited and verified for currency, meaning checked to be still up to date.

The skill's output notes that covenant enforceability and exemption thresholds vary materially by state and locality, and that several such rules have shifted recently. Its review template accordingly asks for an enforceability call with pinpoint cites and a currency note.